Tomasz, a physics graduate student cleaning up simulation scripts, types a five-word follow-up into Claude Code and assumes that only those five words travel to the model, which he imagines is holding the earlier discussion in mind.

That picture is wrong. Every message sent in Claude Code is a new API request, and the model remembers nothing between requests. Each time, it reads the full context, which consists of:

- the system prompt
- the project context
- every prior message and tool result
- the new message

So his short follow-up arrives together with everything that came before it. Prompt caching is what keeps this practical: the API reuses the part it has already processed, bills that re-read at the cached token rate, and fully processes only what changed. Claude Code manages this for him unless he disables it.